**Connection errors in Claude Desktop SSH remote sessions**

Connection errors are failures in which Claude Desktop can't establish the link for an SSH remote session. Three things can block the connection, each of them alone. The first is the organization's allowlist of SSH hosts. The second is the key that the host presents. The third is the SSH client that the device uses to connect.